**Why a store's directory under `/mnt/memory/` has a different name**

If a newly created session on the Claude API shows a memory store's directory under `/mnt/memory/` with a different name than earlier sessions did, a rename of the store is the thing to check. Memory stores are containers for agent memories that get mounted into sessions as directories. Sessions created once a rename has happened take the updated name for that directory. The rename itself is made with the `name` body parameter of the beta Update a Memory Store endpoint.